QSS, short for Quality of Service Subscription, is a Zoom offering that provides near real-time quality-of-service (QoS) telemetry for Zoom Meetings, Webinars and Phone. That description comes from the QSS monitoring use case in the partner-built Zoom plugin for Claude, kept in Anthropic's knowledge-work-plugins GitHub repository. According to the plugin, IT teams can use QSS to monitor network quality, diagnose issues and track performance at scale.